A graduate student in ecology left a half-finished conversation about population models in the standalone Claude Science app and wants to pick it up mid-thought instead of explaining everything again. After he adds the project to Claude at claude.ai/move-claude-science, he can open the moved chat and continue where he stopped. The exception is an organization that uses Claude Science in Cowork only, where moved chats can't be continued.

One of his conversations ran for months. A very long chat shows only its first and newest messages in Claude, so the middle can look missing, but the full text is stored as a file in the project. Another chat may not appear in the chat list at all: when a chat can't be added as a chat, it arrives as a text file in its project.